The response of List RBAC Group Members, a beta Claude API endpoint for Claude Enterprise organizations only, has three top-level fields. `data` is an array of `BetaRBACGroupMember` items, the members themselves. `has_more` is a boolean that tells whether more results exist in the requested page direction. `next_page` is a string or null, and it holds the token for retrieving the following page.